Trying out a question about a photo or diagram with Claude does not require writing an API request. In a chat, the image can be attached the same way as a file or dropped straight into the window; that works on claude.ai. For someone working in the Claude Console, images go directly into any **User** message block of the Playground, at platform.claude.com/playground. Both are ways of using Claude's vision capabilities.